**Create a Memory Store: parameters and headers**

The Claude API's Create a Memory Store endpoint, `POST /v1/memory_stores`, takes three body parameters. `name` is a required string. `description` is an optional string, and `metadata` is an optional map of strings. The headers `anthropic-version` and `anthropic-workspace-id` are both optional strings. Because the endpoint is in beta, `anthropic-beta` must contain `agent-memory-2026-07-22` or `managed-agents-2026-04-01`. The result is a memory store, a named container for agent memories.